In the advisor tool, which is in beta in the Claude API, the set of accepted advisors is smaller for Claude Sonnet 5.6. A request to Claude Sonnet 5.6 that names Claude Sonnet 5.5 as the advisor fails with a 400 error. The request works toward a fix by switching to a supported advisor, and Claude Sonnet 5.6 itself is one of the supported choices.